The export module of a podcast-production suite is built around output streams: today the destination is a local file, and next month it may be a zip archive. A developer adding downloads from Claude Platform wants code that works for whichever stream is supplied.

With the Anthropic Java SDK, `client.files().download(params)` returns a binary response of type `com.anthropic.core.http.HttpResponse`. Calling `response.body().transferTo(...)` inside try-with-resources sends its content to any `OutputStream`. This version targets a file, with `params` standing for the download parameters and `path` for the location:

```java
import com.anthropic.core.http.HttpResponse;
import java.nio.file.Files;
import java.nio.file.Paths;

try (HttpResponse response = client.files().download(params)) {
    response.body().transferTo(Files.newOutputStream(Paths.get(path)));
} catch (Exception e) {
    throw new RuntimeException(e);
}
```

To write into the archive later, the developer swaps the argument of `transferTo` for the archive's stream and leaves the rest as it is.